Embedding Zoom Contact Center on the web can involve two different API keys that come from the same admin location, Contact Center Admin -> Campaign Management -> Web and In-App -> Embed Web Tag. The Contact Center reference in the Zoom plugin (Anthropic's knowledge-work-plugins repository) separates them by job. Client-side initialization of the Contact Center embed, in Web SDK/embed mode, uses `ZCC_WEB_API_KEY`. Campaign authorization for web embed, in campaign/web embed mode, uses `ZCC_CAMPAIGN_API_KEY`.